**`axt-verify events FILE` hung briefly, said an event was "not yet covered" and exited with `3`. Is that a failure?**

A single occurrence is not. The event is pending: its index is beyond the latest published checkpoint, the signed statement covering the entries of your Access Transparency transparency log (beta). Unlike `axt-verify run`, `events FILE` has no later run to settle a pending event, so it waits up to a minute for a covering checkpoint. When none is published in that time, it reports the event as not yet covered and ends with exit status `3`. Run the command again later.

Repetition changes the answer. If two runs at least a day apart report the same event as not yet covered, treat it as a verification failure and escalate it as you would exit status `1`.